A chief information officer at a media company is drafting a memo on adding a real-time check to Claude Enterprise. She wants a statement from a security executive at another company, with a name and title she can cite.

Anthropic's August 5, 2026 announcement of inference hooks, inline data loss prevention (DLP) released in beta for Claude Enterprise, includes one. Andrew Grimmett, Vice President of Information Security at Bandwidth, said: "Inference hooks add a checkpoint to inspect what's flowing to Claude in real time, before the model ever sees it." He added: "This lets us safely move faster on AI without giving up control." The checkpoint he describes is the step in which an organization's security server returns an allow or deny verdict before Claude proceeds. Her memo should attribute the assessment to Grimmett, as quoted by Anthropic.